**I published a custom skill from the Claude Science desktop app. Did it stay on my laptop with everything else?**

No, publishing sends it to Anthropic. Custom skills that a member publishes from the Claude Science desktop app are stored with that member's claude.ai skills. The app sends them over TLS, signed in with the member's Claude account. This differs from conversation history, project files and artifacts, and saved memory, which the app keeps in a local folder that Anthropic doesn't host or sync. Access to the standalone app ended on December 16, 2026 (January 8, 2027 for Enterprise), and Claude Science is now in Claude.